**Q: IT is reimaging my machine on Friday. Will my Claude for M365 stuff survive?**

No, unless you export it before Friday. Claude for M365 holds your chat history, uploaded skills, connector registrations, and sign-in credentials in browser storage on the device itself, and Anthropic keeps no backup of that data. Reimaging destroys it.

The same loss happens when a device is rebuilt, when its profile is wiped, or when it is handed to someone else. Exporting has to come first in every one of these cases, since Anthropic has no backup to restore afterwards. A skill saved to your Claude account is different, because it syncs with the account.